Every time Tomasz, an executive assistant at an engineering consultancy, sends the monthly all-staff recap, people reply asking where they can read the original announcement. He wants to know what the recap should point readers to.

Anthropic's anthropics/skills GitHub repository has an internal-comms skill whose company newsletter guide tells Claude that a newsletter ideally includes lots of links, highlighting significant things that have happened in the company. It names three kinds of material: Google Drive documents that are very relevant, prominent Slack messages from announce channels and from executives, and, more tentatively, perhaps references to emails that went company-wide.

For Tomasz, that means a bullet about a new plan links to its Google Drive document, and a bullet about an executive's announcement links to the Slack message where it appeared.